Context-centric decomposition, the practice of splitting multi-agent work along context boundaries, is described as usually effective in Anthropic's article "Building multi-agent systems: When and how to use them" (January 23, 2026). Under this approach, an agent that handles a feature should also handle that feature's tests, because it already possesses the necessary context. The article sets a condition on any split: work should be divided between agents only when its context can be truly isolated.